**Q: I'm almost through AI Fluency for educators on Claude Academy and I like to review before any test, even a small one. My notes are a bit of a mess, honestly. What should I look back over before the last quiz?**

Center your review on the 4D Framework, because the final quiz of AI Fluency for educators is built around it. The questions cover three areas:

- The 4D Framework itself.
- How the 4D Framework applies to course design and learning objectives.
- The role that the 4D Framework plays in developing assessments and learning materials with AI.

Sorting your notes under those three headings matches what the quiz asks about. It has 6 questions in total and is listed at about 5 minutes.